An event-ticketing company wrote a wrapper that asks staff to confirm everything its agent does, and staff are overwhelmed. The developer wants confirmation only where it matters, such as emailing all attendees.

Claude Managed Agents (beta header `managed-agents-2026-04-01`) handles this with a permission policy, set as `permission_policy` on each tool. With `always_allow`, the server allows the call. With `always_ask`, it holds the call for your approval. With `auto`, it evaluates the call. In Python, a policy looks like this:

```python
"permission_policy": {"type": "always_ask"}
```

Most tools should get `auto`. A tool gets `always_ask` instead when its changes outside the sandbox cannot be undone, as with a sent email. The same applies when relayed end-user text, or text in a tool result, should not be enough to make the tool run.